**What does Claude Code do if a response stream just goes silent? And can I turn that handling off?**

A streaming idle watchdog handles it. When a response stream produces no events for 5 minutes, the watchdog aborts the stream and retries. Claude Code 2.1.196 (June 29, 2026) turned it on by default for all providers, so no opt-in was needed from that version.

To disable it, set `CLAUDE_ENABLE_STREAM_WATCHDOG` to `0`:

```bash
CLAUDE_ENABLE_STREAM_WATCHDOG=0 claude
```

The trigger is idleness, meaning 5 minutes with no events at all, and not the total length of the response. A long answer that keeps producing stream events does not meet that condition.